Players in a chess-coaching app for macOS 27 often think for a long while between questions. The developer would like the opening theory at the top of each conversation to stay stored for longer, and would like to mark exactly where the reusable part ends and the current position begins.

Those wishes correspond to two prompt caching controls: the cache TTL, meaning how long cached content lasts, and breakpoint placement, meaning where the cached portion is marked. Neither can be set in Claude for Foundation Models, the beta Swift package that serves Claude through Apple's Foundation Models framework. Apple's provider protocol has no way to express caching controls, and the package surfaces only what that protocol can represent.

The app still gets prompt caching, because the package applies it automatically. Setting the two controls would take direct Messages API access, and the package is not a general-purpose Messages API client.